**TrueGradient Planning Analysis: what the plugin is and what it contains**

TrueGradient Planning Analysis is a plugin listed in the Claude plugin marketplace. Its listing describes it as five skills that make Claude answer demand, supply and inventory questions "from final, approved TrueGradient data only." That phrase sets the scope of the whole plugin: final, approved TrueGradient data is the stated basis for its answers.

The skills depend on a connection to that data. The plugin requires the TrueGradient connector, which is published in Claude's connector directory. Among the included items, the listing shows an entry named Truegradient that connects to mcp-server.truegradient.ai.

All five skill names begin with the prefix truegradient-. Four concern forecasts and one concerns supply and inventory:

- truegradient-forecast-accuracy
- truegradient-forecast-change
- truegradient-forecast-lookup
- truegradient-forecast-risk
- truegradient-supply-inventory

The lookup skill shows how a single skill is scoped. According to the listing, truegradient-forecast-lookup retrieves three kinds of value from TrueGradient data: the final forecast, actual sales, or the forecast uncertainty interval. A request can be aimed at a specific product, SKU, variant, category, brand, channel, customer, region or time period. A planner who asks for the final forecast of one brand, or for the actual sales in one region, is asking the kind of question this skill is described as handling.